**Q: In the TypeScript Agent SDK, can my `Elicitation` hook tell which MCP server is involved, and whether it's a form or a link?**

Yes to the first, and conditionally to the second. `ElicitationHookInput`, whose `hook_event_name` is `"Elicitation"`, always carries two strings: `mcp_server_name` and `message`. The `mode` field takes `"form"` or `"url"`, but it is optional, so handle the case where it's missing. Three more fields are optional too: the strings `url` and `elicitation_id`, and `requested_schema`, typed `Record<string, unknown>`.

```typescript
type ElicitationHookInput = BaseHookInput & {
  hook_event_name: "Elicitation";
  mcp_server_name: string;
  message: string;
  mode?: "form" | "url";
  url?: string;
  elicitation_id?: string;
  requested_schema?: Record<string, unknown>;
};
```